Adaptive thinking is the mode in which a Claude model decides how much to think, steered by the effort parameter. It is always on for Claude Fable 5.2, Claude Opus 5.6 and Claude Sonnet 5.6. Claude Haiku 5.5 uses adaptive thinking too, though it is not designated always on. Effort has a per-model default on the Claude API: `high` for Claude Fable 5.2, and `medium` for the other three models.